**Q: How does Claude for Outlook actually get at my mail, and does Anthropic end up holding a token to my Microsoft account?**

Anthropic never receives the Microsoft Graph access token. Claude for Outlook uses two routes into your mailbox. The message or calendar event you have open is read through Office.js. Work that reaches across the mailbox or calendar goes through Microsoft Graph: retrieving a full thread, searching, checking free/busy, and moving or flagging messages all fall in that group.

Every one of those Graph calls is made from your browser, and the token that authorizes them is held in the browser's MSAL cache. The token and the content are separate matters, though. If you connect directly to Anthropic, the mailbox content Claude reads does become part of the prompt sent to `api.anthropic.com`.